Create Agent is an endpoint in the Managed Agents beta of the Claude API. It makes a new agent from a JSON body sent with `POST` to `https://api.anthropic.com/v1/agents`. The endpoint is in beta, so a request must carry the value `managed-agents-2026-04-01` in its `anthropic-beta` header. That requirement applies to every call, whichever fields the body contains.

```
POST https://api.anthropic.com/v1/agents
anthropic-beta: managed-agents-2026-04-01
```